**Is there an official example of how Anthropic coordinates several Claude agents at once? I read about the multi-agent results for Opus 4.8 and want to see the structure.**

Yes. The Claude Cookbook recipe "Async multi-agent orchestration", published on June 8, 2026, shows the shape of the two orchestration patterns behind the multi-agent results in the Claude Opus 4.8 system card. The first is a fixed N-agent team: a set number of agents that message each other as peers through a shared hub. The second is async subagents, where agents are spawned dynamically during the run. Both are reduced to their bare messaging and lifecycle mechanics and written with the Anthropic Python SDK and `asyncio`.